**Which Claude Managed Agents operations can be undone?**

Before automating writes against Claude Managed Agents (beta, `anthropic-beta: managed-agents-2026-04-01`), sort them by whether a later call can reverse them. Here an agent is a saved configuration and a session is created from an agent.

**Editable after creation.** A session's `title` and `metadata` stay open to change. UpdateSession sets them with a `POST`:

```
POST /v1/sessions/{session_id}

{"title": "Invoice matching, March"}
```

**Safe or unguarded, as you choose.** UpdateAgent (`POST /v1/agents/{agent_id}`) takes an optional `version`. Sending it makes the update subject to optimistic concurrency. Omitting it makes the update unconditional, so whichever write arrives last wins.

**One-way: removing a budget.** A session's `budget` is its spending cap, with the amount in cents ("500" is $5). UpdateSession removes it when given `null`:

```
POST /v1/sessions/{session_id}

{"budget": null}
```

No later update restores it. A budget can never be added after creation, which also applies to sessions that never had one.

**Terminal: archiving an agent.** ArchiveAgent turns the agent read-only with no unarchive available. Existing sessions carry on, and new sessions cannot reference the agent.

**Archive versus delete.** Both resources archive through a `POST` to an `/archive` subpath, but only one of them has a delete endpoint:

| Resource | Archive | Delete |
| --- | --- | --- |
| Agent | `POST /v1/agents/{agent_id}/archive` (ArchiveAgent, permanent) | None |
| Session | `POST /v1/sessions/{session_id}/archive` (ArchiveSession) | `DELETE /v1/sessions/{session_id}` (DeleteSession) |

A script that wants to retire an agent therefore has only the permanent archive call available.